A restaurant's part-time webmaster has loaded the menu PDF in his JavaScript code, but nothing shows on screen yet. He wants the first page drawn directly on the site.

With pdfjs-dist, the package of Mozilla's PDF.js library, a page is rendered onto an HTML canvas. The PDF skill reference in Anthropic's anthropics/skills repository does it inside an async function, where `pdf` is the loaded document:

```javascript
const page = await pdf.getPage(1);
const viewport = page.getViewport({ scale: 1.5 });

const canvas = document.createElement('canvas');
const context = canvas.getContext('2d');
canvas.height = viewport.height;
canvas.width = viewport.width;

await page.render({ canvasContext: context, viewport: viewport }).promise;
document.body.appendChild(canvas);
```

The viewport gives the page's height and width at the chosen scale, here 1.5, and the canvas is set to those same dimensions. `page.render()` takes the canvas's `'2d'` context together with the viewport. The code awaits its `.promise` and then appends the canvas to the page body.